Reading from one matter while working in another is allowed only when the practice-level CLAUDE.md has `Cross-matter context` set to `on`; otherwise Claude is instructed never to do it. Writes have a condition of their own: the user is shown what changed and asked to confirm first. Both instructions come from the matter-workspace skill in Anthropic's ai-governance-legal plugin, published in the claude-for-legal GitHub repository.